**Decision guide: choosing an Orla Finance Ai Recipes skill**

The Claude marketplace lists Orla Finance Ai Recipes, a plugin that offers finance recipes in the form of skills. This guide matches three common questions to the skill that handles each, after one choice about input.

**What will the skill work on?** If you have a file, attach it, since every skill in the plugin works on an attached file. With the Orla plugin connected, the skills work on live books.

**Is our paperwork ready for the bank?** Choose orla-recipe-account-opening-pack. It fits two situations: the company is opening a business bank account, or the bank is carrying out a periodic review. In both cases the skill checks the company's document pack by working down the bank's own list item by item, and it examines issue and expiry dates.

**Who is allowed to do what with our payments?** Choose orla-recipe-approval-matrix. It establishes which people in the company can start, send and approve payments. It also looks at who can alter payees' bank details, who can book transactions and who can manage the team. The payment approval rules are walked one band at a time, for each proposer.

**What has to be paid this week?** Choose orla-recipe-bills-due. It identifies the supplier bills to pay now, measured against two figures: the cash on hand and a minimum balance, which is set by the person using the skill. It also names the bills that can wait and states the cost of waiting according to the data.